**Q: A colleague told me /spec-to-backlog in the Atlassian MCP plugin reads our Jira backlog and writes a spec in Confluence. Is that what it does?**

Your colleague has the direction reversed. The `/spec-to-backlog` skill converts Confluence specs into structured Jira backlogs, so the Confluence spec is the input and the Jira backlog is the output. The skill belongs to Atlassian MCP, a plugin in the Claude marketplace that connects Claude Code to Atlassian Cloud products. The plugin's listing describes a matching capability, turning specification documents into organized backlogs with proper Epic hierarchies, and suggests the prompt "Convert this spec document into a backlog with an Epic and child tickets".